**Finding out how much a project contains**

How many attachments and how many conversations a project holds can be read from the "Get project details" endpoint of the Claude Compliance API (`GET /v1/compliance/apps/projects/{project_id}`). The attachment total is in `attachments_count`. What counts as a conversation depends on the project's kind: chats, or remote sessions when `is_coordinated` is true, counted up to 5,000. Despite its name, the field that reports either kind of conversation is `chats_count`.